**`output_config.task_budget` accepts a new value on any request**

`output_config.task_budget` holds the advisory token allowance that Claude paces against across an agentic loop in the Claude Messages API (beta, header `task-budgets-2026-03-13`, on supported models such as Claude Opus 5.6). The value is not locked for the life of a task. To change it, send a different object in the top-level `output_config` of the next request. Java and PHP spell the fields `taskBudget` and `outputConfig`; C# and Go use `TaskBudget` and `OutputConfig`. Because the budget is rendered into the prompt, prompt cache entries made under the earlier value no longer match.

```python
output_config = {
    "effort": "high",
    "task_budget": {"type": "tokens", "total": 128000},  # previously 64000
}
```